**Q: Claude's replies through the API run long and slow. Is there a fix that doesn't involve changing models or settings?**

Ask for fewer tokens in the prompt. Outlining the output shape you want, ideally with an example, keeps the model from over-narrating its way to the answer, and fewer output tokens means the full response arrives sooner. In Python, where `MEMO_SYSTEM` is your existing system prompt and `TWO_LINES` describes the format (a decision and a one-sentence reason):

```python
shaped = f"{MEMO_SYSTEM}\n\nRespond in exactly two lines and nothing else:\n{TWO_LINES}"
```

Send `shaped` as the system prompt. The Claude Cookbook on latency optimization recommends asking for a shape wherever the model writes more than anyone reads. A shorter requested answer also shortens reasoning, which matters for tasks that need deep thinking.